**Erasing a scheduled task and its past sessions in Slack**

Pausing or disabling a scheduled task in Claude Tag leaves it on record, so neither one erases it. Getting rid of the task, which Claude Tag calls a routine, along with the sessions it ran requires a delete. One way is to ask Claude in the same channel or direct message where the routine was created. For a channel's routine, an Owner can also use the **Scheduled work** tab. Claude keeps responding after either.